**When even Run now doesn't run a task**

A scheduled task in Claude Code Desktop may be skipped at its scheduled times and also when you click **Run now**. To restore it, open the task's detail page, then either pick a different model or opt to continue with usage credits. This situation can arise when the task is set to a model that requires usage credits on your plan.